**Q: My cleanup script in Rust should just call `delete` on each organization resource in the Anthropic SDK, right? Workspaces, service accounts, invites, users, all of it?**

No, the method name depends on the resource. Under `client.organization()` in the Anthropic Rust SDK, federation rules, service accounts and workspaces have no `delete` method. They have `archive`, which sends `POST` to the resource's `/archive` path, such as `/v1/organizations/workspaces/{workspace_id}/archive`. Awaiting `archive` returns the resource itself: a `FederationRule`, `ServiceAccount` or `Workspace`.

Invites do use `delete`. Organization users and workspace members use `remove`. Both `delete` and `remove` send an HTTP `DELETE`, and they return `InviteDeleteResponse`, `UserRemoveResponse` and `MemberRemoveResponse` respectively.